Two of the essential principles in canvas-design, Anthropic's skill for static visual art in the anthropics/skills repository, are "pure design" and "artistic freedom." Pure design states that the work "is about making ART OBJECTS, not documents with decoration." Artistic freedom concerns the design philosophy, the written aesthetic direction produced in the first step: it should provide creative room, because the next Claude is the one that interprets it visually.